**Q:** Was Claude available in Sourcegraph's Cody from day one, or am I misremembering?

**A:** You remember correctly. From its initial release, Cody, the AI coding assistant that Sourcegraph introduced in 2023, allowed developers to select Claude as the large language model powering its features. The notable addition in 2024 concerned the Claude 3 model family. That year Sourcegraph made the entire family, meaning Claude 3 Haiku, Claude 3 Sonnet and Claude 3 Opus, accessible to developers on every Cody plan, as Anthropic's case study on Sourcegraph reports.